Niklas Gustavsson, Chief Architect and VP of Engineering at Spotify, said in his Office Hours interview with Boris Cherny that someone at the company could now have a working, shareable prototype within an hour or two. Such a prototype shows the idea with real users and real data. Previously, he said, expressing an idea like that meant motivating a group of engineers to build it. The change also helped engineers who were unfamiliar with building in Spotify's mobile apps. He called it unimaginable a year earlier and something now done every day.